**Exact statement text, please**

*Keeping our KMS policies in version control. What does `AllowAnthropicCMEKCrypto` look like once it's scoped to particular Claude workspaces?*

This is the workspace-limited statement for an Anthropic customer-managed encryption key (CMEK) in AWS KMS. It replaces the existing statement with that `Sid`:

```json
{
  "Sid": "AllowAnthropicCMEKCrypto",
  "Effect": "Allow",
  "Principal": {
    "AWS": "arn:aws:iam::915198916910:role/anthropic-cmek-client-us"
  },
  "Action": ["kms:Encrypt", "kms:Decrypt"],
  "Resource": "*",
  "Condition": {
    "StringEquals": {
      "kms:EncryptionContext:anthropic:org_uuid": ["<ORGANIZATION_UUID>"]
    },
    "StringEqualsIfExists": {
      "kms:EncryptionContext:anthropic:compartment_uuid": ["<COMPARTMENT_UUID>"]
    }
  }
}
```

Substitute your Anthropic organization ID for `<ORGANIZATION_UUID>`. In place of `<COMPARTMENT_UUID>`, list the compartment ID of every workspace that uses the key. If the key already protects data, the policy needs one more statement beyond this one.